A customer-owned bucket and key is an Enterprise Frontier Safeguards (EFS) setup that a platform uses when its customer needs to keep safety data in their own cloud account. The platform is the business sending the customer's Claude traffic. The customer holds the bucket in Amazon S3 or Google Cloud Storage, and may add a key of their own, though the key is optional.